# How Claude Measures an Image: Visual Tokens and Resolution Tiers

An image sent to Claude through the Claude API is measured in **visual tokens**. Each 28×28-pixel patch of the image costs one visual token, and a partly filled patch at the right or bottom edge counts as a whole one. In Python:

```python
import math

def count_image_tokens(width: int, height: int) -> int:
    return math.ceil(width / 28) * math.ceil(height / 28)
```

Every model has an image budget made of two limits, and the values depend on the model's resolution tier.

| Tier | Longest allowed side | Maximum visual tokens |
|---|---|---|
| Standard | 1568 pixels | 1568 |
| High-resolution (such as claude-fable-5 and claude-sonnet-5) | 2576 pixels | 4784 |

An image has to satisfy both limits. One that breaks either the edge limit or the token limit is scaled down automatically before the model sees it. The scaling shrinks everything in the picture, so a tiny chart annotation or a narrow gap between two lines gets smaller along with the rest.

Automatic downscaling also changes what a coordinate means. When claude-fable-5 names a pixel position, that position refers to the image it actually saw, after any downscaling, and not to the larger file on your disk. An application that applies those numbers directly to an oversized original lands in the wrong place. The remedy is to do the resize on the client before uploading. The image you hold is then exactly the image Claude sees, and each coordinate maps 1:1 between the two.